**Our asset database strips prefixes from IDs to keep them short. Can I send the bare plugin ID back to the API?**

No. The Claude Enterprise Plugins API expects the full `plugin_id`, including its `plugin_` prefix, and a value without that prefix is rejected with `400`. Store the whole string, or put the prefix back before you call an endpoint such as `GET /v1/organizations/plugins/{plugin_id}`.

A `404` tells you something different: the value does start with `plugin_`, but no plugin with that ID is in your organization's inventory. So `01Hq3vX8kZcN2mB7pR4tY9wL` gets `400`, while `plugin_01Hq3vX8kZcN2mB7pR4tY9wL` gets `404` only if your organization's inventory doesn't hold it.